**I assumed one Zoom Meeting SDK client could hold several meetings open, like tabs in a browser. Is that how it works?**

Generally not. The Zoom plugin, a partner-built Claude plugin in Anthropic's knowledge-work-plugins repository on GitHub, addresses this in the meeting-sdk skill's reference on multiple meetings. Its core constraint is that, in most SDK/client integrations, a single Meeting SDK client instance is designed around "one active meeting session at a time". The wording is "most" integrations rather than all, so the reference describes the usual design and stops short of an absolute rule. For an app that needs two meetings at once, it says you typically need two separate instances of the client.